A podcast transcript summarizer has an ops page meant to show hourly request counts from left to right. The developer sees the hours out of order, and the quiet overnight hours are missing altogether.

Both effects come from how Claude Platform's Usage and Cost Analytics API (beta; `/v1/organizations/analytics/usage` and `/v1/organizations/analytics/cost`) arranges rows. Rows are ranked by `order_by`, largest first. A time series is available once `time_bucket_width` is set, which also requires `ending_at`. Then `order_by=time` lists the newest bucket first, and `order=asc` flips it to oldest first. For this chart, add these parameters alongside `starting_at` and `ending_at`:

```
time_bucket_width=1h&order_by=time&order=asc
```

The missing hours are expected, because empty buckets have no row. If the chart needs a continuous axis, the developer's code has to insert those hours itself.